**Amendment 9: the no-analog-types scope row**

Amendment 9 of the run1-toml difference report, in Anthropic's code-migration-kit-with-claude-code repository, proposed a scope row for no-analog types, the Python types without a counterpart in the TypeScript port of toml 0.10.2's encoder. Decimal, numpy scalars and pathlib would each receive an explicit disposition: either drop the type with its shim class preserved, or provide a typed extension point. The report traced three of the nine SILENCE markers in Translation A, the rulebook-guided port, to this single missing row. A SILENCE marker flags a question the rulebook left unanswered.